Rafael is the Primary Owner of his company's Claude organization, which uses customer-managed encryption keys (CMEK). He is rewriting staff training and wants to know when the separate modes in the message box will merge, and whether he can hold that off.

The change is the unified Claude experience, where chat and Claude Cowork share one conversation. With CMEK, it stays off until an Owner or Primary Owner turns it on. On February 1, 2027, it turns on by default, unless an Owner or Primary Owner selects **Keep disabled** in **Organization settings > Capabilities** before then.

Rafael can turn it on earlier, let the default arrive, or select **Keep disabled** ahead of the date. The date doesn't apply to organizations that also use a HIPAA-ready configuration or zero data retention (ZDR), and ZDR organizations can't have the unified experience enabled.